**Q: Our TypeScript connector uses lazy authentication, so we can't drop JSON parsing on `/mcp`. What settings work alongside Claude file transfers?**

Lazy authentication is the one case where a body parser belongs on `/mcp` in a server that transfers files with Claude. Configure it with a larger limit:

```ts
express.json({ limit: "4mb" })
```

Pair it with an Express error handler that doesn't log the request. Each piece fixes a specific default. Without the `limit` option, `express.json()` refuses a call over 100 KiB. Without your own error handler, Express can log a call that the parser can't read, including the call's `requestState`. Avoid `createMcpExpressApp()`, which adds `express.json()` for you. File transfers use the experimental MCP extension `io.modelcontextprotocol/files`, which may change in breaking ways.